`Claude Code on Windows requires either Git for Windows (for bash) or PowerShell` states a requirement of Claude Code on Windows: one of those two has to be present, and installing a shell fixes the error. Another Windows message, `Claude Code does not support 32-bit Windows`, is resolved by opening Windows PowerShell rather than its x86 entry.